**Quiz grader uses `The answer is (` with `max_tokens` 1. New model rejects it. Steps?**

That final `assistant` message is a prefill, which only Claude 4.5 and earlier models accept. To move to a model such as Claude Opus 5.6:

1. Change the model and delete the `assistant` message.
2. Ask for only the answer's letter in the system prompt.
3. Raise `max_tokens` to cover the whole response. Thinking is always on for Claude Opus 5.6, and thinking tokens count toward the limit.
4. Read the letter from the `text` block, and stop joining it to the old prefill.

```python
import anthropic

message = anthropic.Anthropic().messages.create(
    model="claude-opus-5-6",
    max_tokens=1024,
    system="Reply with only the letter of the correct answer.",
    messages=[{"role": "user", "content": "What is Latin for ant? (A) Apoidea, (B) Rhopalocera, (C) Formicidae"}],
)
letter = next(block.text for block in message.content if block.type == "text")
```

Validate `letter`, since the instruction doesn't guarantee how the response starts.